The Usage and Cost pages of the Claude Developer Console gained the ability to group by API key on December 4, 2024. On the same day, the API keys page received two new columns, **Last used at** and **Cost**, and became sortable by any column. The Console Workbench had been updated two weeks earlier, on November 20, 2024, with support for tool use.